**Network engineer here. Anthropic locks down who can call the tunnel, so I can skip firewall rules around the proxy, right?**

No, keep them. For a Claude Enterprise MCP tunnel, Anthropic's duties include restricting tunnel access so that only Anthropic can send requests, and directing Claude's requests solely to tunnels that your organization owns. That restriction stops callers on the internet.

Network access to the proxy and to your MCP servers is a separate matter, and restricting it is your organization's task. The proxy, the component in your network that decrypts requests and forwards them to MCP servers, doesn't authenticate its caller. Any process able to reach it can reach those servers. A system between Anthropic and the proxy can also inject its own requests despite the tunnel restriction, so each MCP server must authenticate its callers.